**Decision guide: finding the right TRES settings category**

The tres-settings-management skill in the TRES Finance plugin for Claude Code handles any setting read or write, from feature flags to sync boundaries, and responds to phrases such as "get settings" or "enable platform". When a request is vague, it has Claude offer ten categories with plain-language explanations. Match the concern to the category:

- **Gains and losses?** Choose Cost Basis: the calculation method (FIFO, LIFO, etc.), per-wallet vs org-wide, and impairment.
- **When data gets processed?** Choose Commit Pipeline: the automatic processing schedule, priority, stuck detection and sync hours.
- **Movements between the org's own wallets?** Choose Internal Transfers, which governs their detection and matching.
- **Asset values?** Choose Pricing: price sources, stablecoin pegging and swap alignment.
- **The accounting system?** Choose ERP Integration, which controls how data syncs to NetSuite, Xero or QuickBooks.
- **What appears in the interface?** Choose Dashboard & Features: pivot tables, vesting, payments and multi-entity.
- **Staked assets?** Choose Staking: rewards tracking and position management.
- **Reconciling?** Choose Reconciliation, which covers cross-org and subsystem behavior.
- **Scheduled output?** Choose Reports: timing, format and content.
- **Which blockchains and exchanges are enabled?** Choose Platform Collection, which also holds their sync boundaries and filters.

A user who asks why a Xero sync behaves a certain way is pointed toward ERP Integration, while one asking whether an exchange is switched on belongs under Platform Collection.